**Stuck from both sides: the UI refuses and the API has no endpoint.** *Claude Tag read-only mode is on. What's the procedure for a change like this, and is there a catch?*

An organization owner has to turn Claude Tag read-only mode off in claude.ai so the change can be made by hand. Disconnecting a Slack workspace is one such case: the mode refuses it, and the Claude Tag API (beta, Claude Enterprise organizations only) can't do it either.

The catch is that switching the mode off removes all of its protection, not just the rule in your way. No manual change is refused in claude.ai or Slack until an owner turns the mode back on, so include that last step in your procedure.